Someone building a recipe-suggestion app on Claude wants to show teammates how the eval score moved over six rounds of prompt tuning. Their first sketch extends the line past round six to where they hope the score is heading.

Claude Platform's eval workflow calls this round-by-round tuning a hillclimb, and it has a rule for charts on a custom results page (any results page beyond the standard `report.html`). A chart is optional: the required content is a row per variant followed by a table with a row per case. When a chart is drawn, it plots only what was tried each round, in order. For the recipe app, that means the rounds that actually ran, in the sequence they ran, with the projected extension removed. Skipping the chart altogether is equally acceptable.